Hundreds of subtitle files arrive at a translation agency each week, and its developer wants the agent to fetch, check and deliver them from a script that it writes. Her worry is control. She has rules about which tools need a project manager's sign-off, and she suspects that a script would count as one big step and slip past them.

Async tools in Claude Managed Agents fit the job: with them, the agent calls its tools from scripts. The feature is in beta, and its beta header is `managed-agents-2026-04-01`.

Her rules still hold, because permission policies apply to each call that a script makes. A delivery call that needs confirmation doesn't start until she allows it. The hold covers that call and the code that needs its result, while the agent's other work can continue.